**The "Average per document" line in the pipeline summary**

"Average per document" is the last token figure printed by the reporting pipeline in the Claude Cookbook notebook "Claude Skills for financial applications" (October 15, 2025). It adds the input and output totals held in the Python dictionary `pipeline_tokens` and divides the sum by 3 with the integer division operator `//`, so the result is a whole number. The 3 stands for the pipeline's three documents: an Excel analysis, a PowerPoint summary and PDF documentation.

```python
print(f" Average per document: {(pipeline_tokens['input'] + pipeline_tokens['output']) // 3:,}")
```